**Confirming that Linear is live in Claude Tag**

After saving the Linear connector, an admin will want proof that Claude can reach Linear. The sign to look for is Linear showing up among the things Claude reports it can access, which happens when the connector is live. To get that report from Claude Tag, pick a channel that has the connector on, open a new thread, and ask:

```text
@Claude what can you access from this channel?
```